When instructions for Claude concern just one Slack channel or one workspace, a Bundle (Claude Tag's named set of access to tools) is not the feature to reach for. The right step is to change the Claude Tag settings. A team whose setup already runs on Terraform has another route, since Claude Tag can be managed from Terraform. Claude Enterprise organizations are the only ones with access to the Claude Tag API, which is a beta.